The first support hire at a young software company is asked by her founders what half a year of automated support might look like at a business of their kind. She wants an example from a startup, since figures from large firms would not persuade them.

Anthropic's case study on Intercom uses Synthesia, a software company, as its startup example. Within six months of implementing Fin, Intercom's AI support agent powered by Claude, Synthesia saw the agent resolve over 6,000 conversations and save over 1,300 hours. Self-serve support rates reached as high as 87%.

When she presents these numbers, she should note that they describe one company over a six-month window, and that the 87% is reported as a high point rather than an average.